**I copied a script that filters invites with `roles[]=admin`. We're on Claude Enterprise, so that should give me our admin invites, right?**

That value belongs to a different organization type. For Claude Enterprise organizations, the `roles[]` filter of the Claude API's List Invites endpoint (`GET /v1/organizations/invites`) accepts `user`, `owner`, `primary_owner`, `membership_admin` and `managed`. The value `admin` is in the set for Console and API organizations, along with `user`, `developer`, `billing` and `claude_code_user`.

Swap in the Claude Enterprise role names you need:

```bash
curl -g "https://api.anthropic.com/v1/organizations/invites?roles[]=owner&roles[]=membership_admin" \
    -H 'anthropic-version: 2026-10-21' \
    -H "Authorization: Bearer $ANTHROPIC_API_KEY"
```

Repeated values are OR'ed, so this request returns invites whose `role` is either `owner` or `membership_admin`.